**payroll-prep: shifts that cross midnight**

Anthropic's Small Business plugin includes a skill named payroll-prep, which has Claude normalize timesheets into one row per person per day. One of its rules covers overnight work: a shift crossing midnight belongs to the day it started. The rule has one exception. If the business owner's policy says otherwise, the owner's policy decides which day gets the shift.